**Comparison: what the `:admin` suffix changes in Zoom classic OAuth scopes**

Many of Zoom's classic OAuth scopes come in pairs, a plain scope and a variant ending in `:admin`. The `classic-scopes.md` reference in the Zoom plugin for Claude shows each scope's description and associated APIs, and the pairs do not all differ in the same way.

| Plain scope | Its description | Description of the `:admin` variant | API lists |
|---|---|---|---|
| `iq_conversation:write` | "Manage your conversations information" | "Manage all conversations information" | Same set |
| `iq_playlist:read` | "View all playlists information" | Identical | Same set |
| `iq_team:read` | "Get team info in User level" | "Get team info" | Admin list is longer |
| `meeting_summary:write` | "View and manage your meeting summaries" | "View and manage all user meeting summaries" | Same single API |
| `qm_interactions:write` | "Manage the interactions." | Identical | None listed for either |

The team pair is the one in this table where the suffix adds APIs. `iq_team:read` covers only List Account Teams and its deprecated version. `iq_team:read:admin` covers those and adds Get Team Detail, List Team Managers, List Team Members and List Unassigned Team Users.

For playlists, both Zoom IQ scopes cover Get a user's playlist along with the deprecated version of that API. In the Zoom Meeting group, each summary scope has one associated API, Delete a meeting or webinar summary. The two `qm_interactions` scopes make up the Zoom Quality Management group, where the reference supplies a description and no APIs. For conversations and meeting summaries, the difference shows only in the wording, which moves from "your" to "all".